`APIStatusError` in the Anthropic SDK for Ruby means that the service answered with an error. It carries `url`, `status`, `headers`, `body` and a parsed `type`, which is the body's `error.type`. The factory `APIStatusError.for` chooses the concrete subclass by status: `BadRequestError`, `AuthenticationError`, `PermissionDeniedError`, `NotFoundError`, `ConflictError`, `UnprocessableEntityError`, `RateLimitError` or `InternalServerError`. For any other status it gives a plain `APIStatusError`.